Setting up a second organization, in a different AWS account, is the route to HIPAA readiness for Claude Platform on AWS customers whose existing organization has a Zero Data Retention (ZDR) arrangement. An active private offer is required for the new organization too. The separation is needed because having no ZDR arrangement is among the conditions for turning on HIPAA readiness in the Claude Console.